**Google accounts or another identity provider for Claude Desktop users**

Users whose identities come from a provider other than Google accounts authenticate through the **Workforce Identity** credential kind, which asks for **Workforce Identity audience** and **Workforce Identity IdP (OIDC)**. Users with Google accounts get **Interactive sign-in**, backed by your own Desktop-app OAuth client, whose values go in **Google OAuth client ID** and **Google OAuth client secret**. These are the Enterprise Admin Console recommendations for a Claude Desktop 3P deployment that sends model requests to Google Cloud's Agent Platform.